Every Friday, product manager Lena copies issues out of Linear, pulls a planning document from Google Drive, pastes both into Claude Code and then carries the summary over to Slack by hand. She would like Claude to reach those tools itself, and preferably to do the job without her.

MCP connectors handle the first wish. They connect Claude Code to external services, with Slack, Linear and Google Drive among them.

A cloud scheduled task, formerly a routine, handles the second. It is a saved Claude Code configuration made of a prompt, one or more repositories and a set of connectors, packaged once and run automatically. Lena creates one at claude.ai/code/routines or with `/schedule` in the CLI, includes those connectors and attaches a weekly schedule trigger. Cloud scheduled tasks are in research preview and available on Pro, Max, Ultra, Team and Enterprise plans.